Claude Data, Anthropic's product formerly called Claude Dashboards, is available on all paid Claude plans. It works on web, desktop, and mobile. It has one stated requirement, which is a data connector that links Claude to a data source, and Anthropic's changelog gives a warehouse or a CRM as examples of such a connector.